Skiers text a resort's Go bot about open lifts, and Claude consults a snow-report function before answering. The developer has set up automatic function calling but still needs three things: words on screen as they arrive, failures caught, and the closing reply stored.

With the Claude API Go SDK's beta streaming tool runner, created by `client.Beta.Messages.NewToolRunnerStreaming` and here named `runner`, one pattern covers all three:

```go
for events, err := range runner.AllStreaming(ctx) {
    if err != nil { log.Fatal(err) }
    for event, err := range events {
        if err != nil { log.Fatal(err) }
        fmt.Print(event.Delta.Text)
    }
}
message := runner.LastMessage()
```

The outer range yields an `events` sequence with an error, and the inner range yields single events with their own error, so `err` is tested at both levels. `event.Delta.Text` is empty unless the event is a text delta, which lets it be printed unconditionally. Once both loops end, `runner.LastMessage()` supplies the message to store.